For the tightest scope on a customer-managed encryption key (CMEK) on Claude Platform on AWS, compartment IDs aren't enough. In the sample AWS KMS key policy they sit under `StringEquals` in the encrypt and decrypt statement only, while the `kms:DescribeKey` statement checks nothing beyond `ArnLike`. Closing that gap means listing full workspace ARNs, as a JSON array that covers all workspaces the key is attached to. The array replaces the `aws:SourceArn` value in both statements for `aws-external-anthropic.amazonaws.com`. You can then keep or drop `StringEquals`.